**Artifact activity in the Claude platform's organization Analytics API**

The Analytics reference of the Claude platform's organization API describes artifact creation through an object named `AnalyticsArtifactActivity`. One instance covers a single bucket on a given day. A bucket is a pairing of two properties, `artifact_type` and `is_shared`, and the object holds the artifact-creation activity for that pair on that day.

The space of possible buckets is small and finite, and the reference calls it a cube. One axis is the canonical MIME type, which has 8 values, `other` among them. The second axis separates shared artifacts from private ones. Because the combinations are so few, the response contains the full set of non-empty buckets. It is not a ranked list, and it is not paginated.

Coverage changes at a fixed date. Artifacts from Claude Code and Cowork are reported under the MIME type `text/html`, and they are counted from 2026-08-17 onward. Days before 2026-08-17 contain claude.ai chat artifacts only. A series of `text/html` counts that spans this date therefore draws on two different populations: chat artifacts alone for the earlier days, and a population that includes Claude Code and Cowork artifacts from that day on.